**A description that is too long**

The marketing lead at a small accounting startup handed Oren a three-sentence pitch to use as the summary of their Model Context Protocol (MCP) server. He pasted it into the listing file, and the file now fails validation.

Length is the likely cause. The MCP Registry (currently in preview) limits the `description` field in `server.json`, the server's metadata file, to 100 characters, and longer descriptions fail validation. The fix is to keep the text focused on what the server does. A weather server, for instance, needs only this much:

```json
"description": "An MCP server for weather information."
```

Oren trims the pitch to one short statement of function. He can then check the file with the official CLI, whose `validate` command tests `server.json` without publishing it:

```bash
mcp-publisher validate
```